# Troubleshooting vim editor mode in Claude Code

These entries apply when the Claude Code prompt uses vim-style editing, which has NORMAL, INSERT and VISUAL modes.

**Typing `/` opens a search instead of the command menu.**
You are in NORMAL mode, where `/` starts reverse history search, the same feature as `Ctrl+R`. The empty search prompt displays a hint with the way out: press `Esc`, then `i`, then `/`, and the command menu opens.

**`j` or `k` shows an entry from command history.**
When the cursor sits at the beginning or end of the input and has nowhere further to go, `j` and `k` step through command history. The `↑` and `↓` keys do the same in that position.

**The left arrow opened agent view.**
On an empty prompt, `←` opens agent view. This happens from NORMAL mode as well as from INSERT mode.

**`Ctrl+[` doesn't return to NORMAL mode.**
`Esc` and `Ctrl+[` both enter NORMAL mode from INSERT or VISUAL. If your terminal uses the Kitty keyboard protocol, `Ctrl+[` requires Claude Code v2.1.242 or later. Use `Esc` on older versions.

**`%` doesn't jump to the matching bracket.**
Check your version first, since `%` requires Claude Code v2.1.301 or later. The motion pairs `()`, `[]` and `{}`. When the cursor isn't on a bracket, it takes the next bracket on the current line as its starting point and jumps to that bracket's partner.